# How to offboard an administrator in Claude for Government

These steps cover a departing Primary Owner or tenant admin when members are provisioned through SCIM, the directory sync that lets an identity provider create, change and deactivate accounts. A tenant is the level above organizations.

1. **Hand over the role first.** Release 2026.09.16.1 made SCIM provisioning reject a request to deactivate an organization's primary owner or a tenant's last admin. The request is refused until ownership is transferred or another admin is added.

2. **Know what removing tenant admin rights does.** For a person who is not yet in an organization, release 2026.09.15.1 ended the ability to request an emailed sign-in link after removal. At their next single sign-on, the sign-in routing rules place them like any other member.

3. **End open sessions.** On the Users page, open the member's row menu and choose **Sign out everywhere**, added in release 2026.09.16.1. It ends all of that member's sessions.

4. **Deactivate the account in the identity provider.** If the member is not yet linked to their directory entry, SCIM returns an error that says what to do first. Release 2026.09.16.1 introduced that error for deactivations and for email address changes.

5. **Confirm the sign-out if you want a record.** The Compliance API logs step 3 as `user.sessions_revoked`. Release 2026.09.11.1 added tenant-level keys, which return the events of every organization in the tenant along with tenant-level activity. Tenant administrators could create, list, and revoke them on the tenant portal's **Compliance API keys** page under Settings. Release 2026.12.16.1 renamed that page **Admin API keys** where tenant usage keys (beta) are available.